**Imports and constructor option for a URL check**

Getting your URL rules applied to Claude's `navigate` calls takes two imports and one constructor option. In the TypeScript SDK's beta browser toolset, `BetaURLContext` and `ToolError` share a module. In Python, `ToolError` comes from `anthropic.tools` and `BetaURLContext` from `anthropic.tools.browser`. You supply the function when you create the driver, as `urlPolicy` in TypeScript or `url_policy` in Python. `MyBrowser` (driver class), `backend` (browser controller) and `isAllowed` (URL test) are your code.

```typescript
import { type BetaURLContext, ToolError } from "@anthropic-ai/sdk/helpers/beta/toolsets";

function urlPolicy(ctx: BetaURLContext, url: string): void {
  if (!isAllowed(url)) {
    throw new ToolError(`blocked: ${url} is not on an allowed host`);
  }
}

const browser = new MyBrowser(backend, { urlPolicy });
```